An OpenAPI spec can supply the schema for Claude's reply, but it may need editing first. If it carries `nullable`, take that out, along with any other keyword that is foreign to JSON Schema. Look for features the Claude API doesn't support and remove those too, because leaving one in produces a 400 error. Finally, go object by object and set `"additionalProperties": false` on each. These edits are the required preparation for passing a raw schema to structured outputs through `output_config.format`.